A novelist's writing assistant on Claude Fable 5.2 holds very long sessions, and prompt caching keeps them efficient. Whenever the author moves to a new chapter, the app updates a "current chapter" line in the standing instructions, and the next request reuses none of the conversation.

The cause is ordering. The Claude API renders a prompt as `tools`, then `system`, then `messages`, and caching matches on the exact prefix. Editing the top-level `system` field changes bytes ahead of the entire conversation history, so every cached turn is re-processed uncached.

A mid-conversation system message avoids this. The app appends `{"role": "system", "content": "The author is now working on chapter 12."}` to `messages[]` after the latest user turn. It sits behind the history, which leaves the cached prefix intact. Claude Fable 5.2 supports it without a beta header on platforms that offer it; Claude Sonnet 5 lacks it.